A university's events technician is building a small control panel for Zoom webinars. It has three buttons: one removes an audience poll, one edits the survey, and one changes the state of the live stream. She needs a permission for each button.

In Anthropic's knowledge-work-plugins repository, the Zoom plugin's granular-scopes reference maps Zoom API endpoints to granular OAuth scopes, which are per-endpoint permission strings. According to it, Delete a webinar poll uses `webinar:delete:poll`, Update a webinar survey uses `webinar:update:survey`, and Update live stream status uses `webinar:update:livestream_status`. Each also has `:admin` and `:master` variants:

```
webinar:delete:poll:admin
webinar:update:survey:admin
webinar:update:livestream_status:master
```

The third name is easy to confuse with `webinar:update:livestream`, which the reference lists for a different endpoint, Update a live stream. Her status button matches the scope ending in `livestream_status`.